Suppose you find that only the connect token of your Claude Enterprise MCP tunnel could be exposed. With one kind of token involved, respond to it as a leak, and do likewise if only the setup token is affected. The situation is different when both tokens, a private key, or an Owner's account are exposed. Any of those three calls for the response to a compromised MCP tunnel.